Keeping the cost of Claude Haiku 5.5 session reviews in bounds on a self-hosted Claude Managed Agents server depends on one human choice and one automatic stop. An administrator makes the choice by picking fewer agents for review. The stop happens when checks hit $2,000 USD of daily spend at list prices. Agent selection and the daily limit are the names of these two ways to control risk detection spend.